Turning thinking off on the Claude API does not guarantee that older thinking blocks leave the context. Blocks of reasoning from earlier turns can remain there and be billed as input even when the current request has thinking disabled. Separately, a thinking block can be dropped after a switch to another model or after an edit to the conversation history. The rules for those two cases are known as preserved thinking.